**Q: Why would repeated keep-alive requests come out cheaper than simply paying once for the 1-hour prompt cache on Claude Fable 5.1?**

The reason is the gap between read and write prices. On Claude Fable 5.1 a cache read costs 0.025x the input price, while cache writes keep the standard multipliers. At launch prices that meant $0.25 USD per million tokens for a read, $12.50 for a 5-minute write, and $20 for a 1-hour write.

A keep-alive is a `max_tokens: 0` request that re-reads the unchanged prefix every 4 minutes, so each one is cheap, and the 1-hour write premium ends up the larger bill. Anthropic's measurements found one exception: with 45-minute pauses between turns, the keep-alive requests cost more than the premium.